**I just applied a connector to our channel, went back to the thread we'd been using, and Claude still acts like it isn't there. Did my change fail?**

The old thread can mislead you. In Claude Tag, an existing Slack thread isn't told about a connector added after the thread began, although the connector works there when the request names the service. You have two valid tests: start a new thread, or stay in the current one and ask Claude to use the service by name.

For a clear confirmation, post this in a new thread in the channel:

```
@Claude what can you access from this channel?
```

If the service appears in Claude's answer, the connector was applied successfully.